Generating an answer through Loopio in Claude involves four separately named tools. One is named for starting, `start_generate_answer`. Two are named for retrieval, `get_generate_answer_status` for the status and `get_generate_answer_result` for the result. The fourth, `list_generate_answer_sources`, is named for listing sources. They are part of the Loopio plugin in the Claude Marketplace, which connects Claude to Loopio's AI-powered RFP (request for proposal) and proposal response platform and requires an active Loopio subscription.